A company is leaving its old messaging vendor for Zoom, and the engineer running the move wants years of conversations to come along, then needs to look up which Zoom users and channels the old ones became.

Two classic OAuth scopes handle this, according to the Zoom plugin's `classic-scopes.md` in anthropics/knowledge-work-plugins. `chat_migration:write:admin` is described as "Migrate chat history from another vendor", and its APIs are Migrate a chat channel, Migrate channel members, Migrate chat messages, Migrate chat message reactions, and Migrate 1:1 conversation or channel operations. The lookup belongs to a separate permission: `chat_migration:read:admin` views information about a chat history migration through Get migrated Zoom user IDs and Get migrated Zoom channel IDs. Because the engineer both moves data and retrieves the resulting IDs, her app requests both scopes.